An administrator who rewrites the organization's instructions or edits the allowed SSH hosts may want the update to reach users while their apps stay open. Many, though not all, managed MCP servers can be changed in the same way. For Claude Desktop 3P deployments configured in Anthropic's Enterprise Admin Console, the version that lets these changes apply with no relaunch is Claude Desktop 20.24353.0, and later versions do the same.